**Will our Fable 5.1 automation survive a move to Azure hosting?**

*We run Claude Fable 5.1, and Fable 5 in one older job, with the computer use tool. Management wants everything on Microsoft Foundry hosted on Azure. I expect it's a simple endpoint swap?*

That move needs a model change too. Microsoft Foundry (hosted on Azure) lists neither Claude Fable 5.1 nor Claude Fable 5 for the computer use tool, Claude's screenshot, mouse and keyboard control of a desktop.

It is the only gap for these two models. Both have the tool available on the Claude API, Claude Models on Google Cloud (Anthropic managed and Google managed), Microsoft Foundry (hosted on Anthropic), Amazon Bedrock, Amazon Bedrock (bedrock-runtime) and Claude Platform on AWS. If staying within Microsoft Foundry is the goal, the Anthropic-hosted option lets you keep both Fable models.